Anyone who uses a webpage is able to read a credential contained in that page's code. For a web app built on the Claude API, this means keeping the credential, and the API calls, out of code that runs in users' browsers. The usual design has the front end send its requests to the app's own back end, which keeps the credential and calls Claude.